# True or false: six claims about adopting Claude Opus 5.6

Each claim concerns Messages API code that is moving to `claude-opus-5-6`.

**"Updating the model ID is the first step."** False. First confirm that your platform offers Claude Opus 5.6. After that, change the ID and update any SDK, framework, or gateway that must recognize it.

**"The data retention requirement matters only to ZDR customers."** False. It must be met by anyone who has ZDR (zero data retention) and by anyone who uses a cloud platform.

**"A conversation that switches models keeps sending all of its history."** True, for every starting model. Code from Claude Opus 5.5, 5, 4.8, 4.7, 4.6, 4.5, 4.1, Claude Sonnet 5.5, or Claude Sonnet 5 must also leave earlier turns unedited and send each thinking block back.

**"Code from Claude Opus 5 can leave the effort level unset."** False as a migration plan. The default effort on Claude Opus 5.6 is lower than on Claude Opus 5, and the level should be set explicitly. The same step applies from Claude Opus 4.8, 4.7, 4.6, 4.5, Claude Sonnet 5.5, and Claude Sonnet 5.

**"Fast mode requests need a second look."** True when the starting model is Claude Opus 5.5, 5, or 4.6. Check every request that asks for fast mode.

**"Claude Opus 4.1 code has steps that no other starting model has."** True. It must handle the `model_context_window_exceeded` stop reason, and it must update the text editor tool if it still uses an earlier version.